**I assumed the vendor connectors in Claude for Legal were shared across the suite, so I expected Everlaw and Box in whichever plugin I installed. Why isn't that so?**

Because many default connectors in Anthropic's Claude for Legal ship with a single plugin. CONNECTORS.md in anthropics/claude-for-legal lists these single-plugin defaults:

- corporate-legal: Box
- commercial-legal: Ironclad, and DocuSign / DocuSign CLM
- litigation-legal: Everlaw, Trellis and Aurora
- legal-builder-hub: Lawve AI
- product-legal: Linear, Atlassian (Jira) and Asana

Everlaw is therefore in the default `.mcp.json` (the plugin's connector list) of litigation-legal, and Box is in that of corporate-legal. Only Slack and Google Drive ship with all 12 plugins.